**Reading `null` correctly in Claude API responses**

Around refusals, the Claude Messages API uses `null` in three places, and it means something different in each. A refusal is a 200 response whose `stop_reason` is `refusal`, and that field is the test to run before interpreting any of them.

The first place is `stop_details` itself. In the default setup the object is populated for refusals and is `null` for every other stop reason. The pattern changes under Resumable Messages: each response then carries `stop_details`, and the `type` inside it mirrors `stop_reason`. A detector built on whether the object exists would flag normal responses as refused once that feature is switched on.

The second place is inside the object. When `category` and `explanation` are both `null`, the request was still refused, and the refusal just matches no named category. No later update will supply values. Since `category` is the field intended for code, handlers should also let unrecognized values through, while `explanation` goes to the screen unparsed.

The third place is compaction, where a call writes a summary of earlier messages. Safeguards cover that call and can decline it. With threshold compaction, the response then includes a `compaction` block with `content` equal to `null`, next to a `refusal` stop reason. This `null` means that no summary was written. No other model steps in, because fallback isn't run for a declined summary. An application that swapped its history for that block would lose the conversation, so the original messages must be kept.